Jonah is reviewing a Python script that fills in a sales report for a bike shop. It produces the right numbers today, and he wants a clear picture of what good and bad cell-writing code looks like.

The `xlsx` skill in the Excel demo of Anthropic's claude-agent-sdk-demos repository shows both. It labels this wrong, because Python computes the result and only a fixed number reaches the cell:

```python
total = df['Sales'].sum()
sheet['B10'] = total  # Hardcodes 5000
```

It labels these correct, because each writes a formula string that Excel calculates:

```python
sheet['B10'] = '=SUM(B2:B9)'
sheet['C5'] = '=(C4-C2)/C2'
sheet['D20'] = '=AVERAGE(D2:D19)'
```

The first gives a total, the second a growth rate and the third an average. Formulas let the spreadsheet recalculate when its data changes, so Jonah should flag lines that assign a Python-computed result to a cell.